**Describing a color, common content and four documents in one file**

To describe a differentiated lesson set, Anthropic's k12-lesson-differentiation skill needs three things at the top level of its JSON. A primary color goes in `theme` as `{primary: "#…"}`, content registered a single time goes in `shared`, and the four documents go in `documents[]`. Every document is written as free-form `sections`, each pairing a `heading` with its `blocks`. These three parts make up `differentiation.json`, and `references/example_differentiation.json` shows one completed as a worked example.